The syntax of `ant profile set` in the Claude Platform `ant` CLI puts the key first and the value second, and each run edits one key of a profile (a named sign-in). The `--profile` flag names the profile being edited. In this example the key is `workspace_id`, the value is a `wrkspc_...` ID, and the profile is `other-ws`. Changing `workspace_id` leaves already issued credentials unchanged until `ant auth login` runs again under that profile.

```bash
ant profile set workspace_id wrkspc_01... --profile other-ws
```